**I use Claude Desktop on macOS every day and am moving to Ubuntu. My understanding is that the Linux beta behaves the same, minus a couple of features. Correct?**

Correct. Anthropic's announcement of June 30, 2026 says that in the Claude Desktop beta for Linux, chat, Claude Cowork, and Claude Code work as they do on macOS and Windows, with two exceptions: Computer Use and dictation. If your daily routine on macOS relies on either of those, it is the part that the parity statement excludes. For the rest of chat, Claude Cowork, and Claude Code, Anthropic describes the Linux behavior as matching the macOS and Windows apps.